**What do I get back from a Claude survey? Can I export it?**

Surveys created at Analytics > Surveys, in the Analytics settings of a Claude Team or Enterprise organization, are short in-product questions shown to users as a small card in Claude Cowork or chat. You review the answers in aggregated form, and the results give you three things. Response rates tell you how much of a response a survey drew. A breakdown splits the results by surface and by group. Finally, each survey has a CSV export of its own, so you can take that survey's results out of Claude for your own analysis.